`clls_`, `wrkspc_` and `user_` are the identifier prefixes in a session object returned by List local sessions, the Claude Compliance API endpoint `GET /v1/compliance/apps/sessions/local`. The session's `id` begins with `clls_` and should be treated as an opaque string, since its format may change without notice. A `workspace_id` begins with `wrkspc_`, as in `wrkspc_01SvYKoWVRVHoEbwESNvzYdR`, and is null when the session is not attributed to a workspace. A `user.id` begins with `user_`, as in `user_01GpKpLmNoPqRsTuVwXyZaBc`. The field `organization_uuid` has no prefix and holds a plain UUID.